**LG CNS and the Market for Legacy Modernization**

LG CNS is the part of LG Group that handles IT services and digital transformation. It employs approximately 7,000 people, earned $4.2 billion in revenue in 2025, and has spent more than 35 years building and operating mission-critical systems for financial institutions, manufacturers and public-sector organizations.

The migration requests that reach the company follow a pattern. Some customers have stored procedures over 10,000 lines long that must move to a modern database. Others want Oracle Forms screens rebuilt in React. Many need to retire MiPlatform, the proprietary UI platforms that dominated Korean enterprise IT two decades ago and have now reached end of service. Hyosup Bae, Director and Head of Build Center at LG CNS, described the customer's dilemma this way: "From the customer's perspective, modernization is clearly necessary, but cost, timeline, and quality risks make it difficult to initiate."

The company's response is LG CNS Build Factory, a turn-key software development service that modernizes decades-old enterprise systems at production scale. Claude Code is its engine. LG CNS also made Claude Code the standard development approach across the Build Center, the technology delivery organization of 200 engineers that Bae leads.

Anthropic's case study on LG CNS credits Claude with making a new category of project viable: modernizations that customers had put off for years because of cost, risk and a shortage of specialists. Bae framed the return on investment in those terms rather than in terms of speed alone. "The ROI is not simply that we did it faster," he said. "The ROI is that we made a previously difficult-to-start project possible."